# Four Validation Patterns for Slash Commands, Compared

Claude Code slash commands should validate inputs and resources before processing, according to the command-development skill of the plugin-dev plugin (anthropics/claude-plugins-official). It gives four patterns: argument validation, file existence checks, plugin resource validation and error handling. All four run inline bash, written as an exclamation mark before a backticked command, and then tell Claude what to do with each result. In the code, `$1` is the command's first argument and `${CLAUDE_PLUGIN_ROOT}` is the plugin's absolute path.

```markdown
Validate environment: !`echo "$1" | grep -E "^(dev|staging|prod)$" || echo "INVALID"`

Check file exists: !`test -f $1 && echo "EXISTS" || echo "MISSING"`

- Script: !`test -x ${CLAUDE_PLUGIN_ROOT}/bin/analyze && echo "✓" || echo "✗"`
- Config: !`test -f ${CLAUDE_PLUGIN_ROOT}/config.json && echo "✓" || echo "✗"`

Execute build: !`bash ${CLAUDE_PLUGIN_ROOT}/scripts/build.sh 2>&1 || echo "BUILD_FAILED"`
```

These lines come from four separate example commands, which behave as follows.

| Pattern | What is checked | On success | On failure |
|---|---|---|---|
| Argument validation | The value of `$1` | Deploy to `$1` | Explain the valid environments (dev, staging, prod) and show the usage `/deploy [environment]` |
| File existence check | The file named by `$1` | Process it with the file reference `@$1` | Explain where to place the config file, show the expected format, provide an example configuration |
| Plugin resource validation | The plugin's script and config | Run the analysis if all checks pass | Report the missing components |
| Error handling | The outcome of the build script | Report success and the output location | Analyze the error output, suggest likely causes, provide troubleshooting steps |

The plugin resource example declares `allowed-tools: Bash(test:*)` in its frontmatter. The first two patterns examine what the user supplied, the third examines the plugin's own setup, and the fourth deals with a script that has been run.